It is the end of the week, and Tomás, a talent acquisition lead, has three things ahead of him: narrowing applicants down to a shortlist, getting ready for a meeting with a hiring manager, and going over the state of his team's pipeline. Each depends on information stored in Manatal.

The marketplace listing for the Manatal plugin for Claude names exactly these three uses. It says that with recruiting data within reach, a user can move faster on decisions that matter, and it gives candidate shortlisting, meeting preparation and pipeline reviews as the range. That speed-up is the listing's own claim. The reasoning behind it is that the plugin brings Manatal into Claude, so Tomás can work with his candidates, jobs and matches in plain language while he prepares each decision.